**Building a drag from separate moves, presses and releases**

A gesture that is more than one start point and one end point can be assembled from smaller actions. Claude positions the pointer with `mouse_move` (`coordinate: [x, y]`, no click, also useful for hovering), presses with `left_mouse_down`, and lets go with `left_mouse_up`. The press and release members have empty input, so they act at the current cursor position. A simple press-drag-release needs only one call, with input such as `{"start_coordinate": [200, 300], "coordinate": [600, 300]}` and optional modifier `text`. That Claude API computer use member in `computer_toolset_20260801` is `left_click_drag`.